Your stored website password gets entered in a browser running on Anthropic's servers whenever Claude signs in through the cloud browser. Choosing a different permission mode doesn't change that, since it holds for both "Always allow" and "Ask every time." Saved passwords are not used for training Anthropic's models. These points describe saved logins, the beta Claude feature gradually becoming available in the US on Pro, Max, and Ultra plans.